An IT administrator, Grace, rolls out Claude Code across company laptops, and her organization has settings that users must agree to. She worries that the agreement question will pop up in the middle of an install or update and hold the command up.

Claude Code 2.1.246 addressed that. The two commands involved are:

```bash
claude install
claude update
```

When a managed-settings consent prompt is pending, these commands no longer show it mid-command. They defer it to the next interactive session instead.

The prompt isn't dropped. A developer on one of Grace's laptops who runs `claude update` with consent still pending will see the update proceed without the question, and will then meet the consent prompt the next time they open an interactive Claude Code session.